Anthropic's guide "The AI investment firm" sets out where legacy modernization begins at an investment firm. Its premise is that agents work best on systems they can read. For that reason, the first step is for Claude to map the legacy system and pull out the business rules that are buried in its code. Decisions about how to modernize the system come after that mapping.